**`--json-schema is not a valid JSON Schema` in Claude Code**

`Error: --json-schema is not a valid JSON Schema` is what Claude Code prints when the schema given to `--json-schema` in non-interactive mode fails JSON Schema compilation. The `claude` command exits with code 1 and does not run the prompt. What follows the second colon is the validator's diagnostic, which names the keyword or location that failed. Correct that part of the schema, then rerun the command. Versions before v2.1.205 produced unstructured output with no error instead.

```text
Error: --json-schema is not a valid JSON Schema: data/type must be equal to one of the allowed values
```